**Tracing the very first message a Ruby script sends to Claude**

A short Ruby script may make just one Claude API call, so that call is the one to trace. The OpenTelemetry tracer provider has to be registered already when the Anthropic SDK call runs, which puts registration higher in the file than `client.messages.create`. Registration is done with a block passed to `OpenTelemetry::SDK.configure`.

```ruby
OpenTelemetry::SDK.configure do |config|
  # ... add a span processor ...
end

client = Anthropic::Client.new
message = client.messages.create(
  model: "claude-opus-5-6",
  max_tokens: 1024,
  messages: [{role: "user", content: "Hello, Claude"}]
)
```